**Save and restart to finish adding an MCP server**

The last step in connecting a Model Context Protocol (MCP) server to Claude for Desktop is restarting the app, done once the edited configuration has been saved. If you have just written a new server entry, for example one for the Python weather server with its `get_alerts` and `get_forecast` tools, write the change to disk first and restart afterward. The file being saved is `claude_desktop_config.json`.